Halfway through revising a course syllabus, a teacher on the Claude Max plan sees a notice that she is close to her usage limit. She had already prepaid for extra usage, yet the notice stays on screen, so she assumes that she has been cut off and closes the chat.

She could have kept typing. On the Pro, Max, and Ultra plans, Claude shows a notification as a subscriber approaches the session limit or one of the weekly limits. That notification may still be visible at the moment usage switches to usage credits, the pay-as-you-go option that takes over after included limits, so it can look like a block. Provided that usage credits are enabled and funds are available, the next request goes through on credits and the notification changes to "Now using credits."